**Cleaning up a session without losing a run's work**

To archive or delete a Claude Managed Agents session (beta) safely, get its dynamic workflow runs closed first. Either have the agent stop them or wait until every run has sent `workflow_run.status_ended`, remembering that a paused run may never finish unprompted. Send the archive or delete once the session is `idle`. Skipping these steps has two possible outcomes. The server may accept the request and end the open run, cutting off work you still wanted. Or it may refuse with a 400 regardless of the session's reported status, and `error.details.error_code` can then be `"workflow_run_open"`.